**`thread` and the thinking configuration**

`thread` is the Claude API request field for message threads, and a thread fixes its `thinking` configuration. Two fields inside `thinking` are exempt. One is `display`, which sets the text that thinking blocks hold. The other is `block_binding`, which is part of preserved thinking and needs the `thinking-binding-controls-2026-08-01` beta. Everything else in `thinking`, such as `type`, stays the same for the thread.